# Proof before passing: the verify gate

Among the example Claude Code hooks in Anthropic's repository anthropics/cwc-long-running-agents is a pair that controls when an agent may record a test as passing. The two scripts are `.claude/hooks/track-read.sh` and `verify-gate.sh`. Acting together, they deny any attempt to mark a test as passing until evidence has been Read, where evidence means something like a screenshot or a console log.

The same idea appears in written form in the config's `.claude/CLAUDE.md`, which lays down three conventions for the agent: a progress-file convention, work on one feature at a time, and proof before passing. The third convention is the one that the hook pair backs up with an actual denial.

The gate protects a results file that lists outcomes. The config's README offers this minimal starting point, with placeholder feature names and every feature beginning in the failing state:

```json
{ "feature-1": { "passes": false }, "feature-2": { "passes": false } }
```

One limit of the example implementation matters when reading such a file. Evidence is tracked at the level of the session, not the individual test. Opening any screenshot unlocks one write to the results file, and the gate does not match the screenshot to the test being updated. A screenshot of `feature-1` would therefore unlock a write that changes `feature-2`.

Projects that want per-test evidence tracking have to build it. The README suggests two changes: extend `track-read.sh` so that it records the test ID to which each screenshot belongs, and have `verify-gate.sh` match on that ID.